A data engineer at a bike-share operator loads Claude API traces into a warehouse table. She notices occasional identical rows, and after a long outage of her receiving endpoint, new rows stopped altogether.

Both symptoms follow from how the Claude API delivers its OpenTelemetry spans (beta) to a telemetry destination, the endpoint registered in the Claude Console. Spans arrive as OTLP/HTTP protobuf with gzip, at least once, so duplicates happen. She should dedupe on trace ID plus span ID.

The API also disables a destination that redirects, resolves to a private IP, or fails for 24 hours straight, and a disabled destination drops spans. She should check her endpoint against those three conditions and look at the destination under Settings > Telemetry destinations. A working destination is marked Healthy within about a minute of the first span.